Farid supervises a help line, and his developer streams its calls to a live coaching tool. For a weekly report, Farid wants to know whether each stream ended because the caller dropped or because the agent did.

Zoom RTMS, which sends media from a server to a client, records why a stream stopped in the `RTMS_STOP_REASON` enum, and some values concern Zoom Contact Center (ZCC). The RTMS data types reference in the Zoom plugin for Claude (anthropics/knowledge-work-plugins) gives 21, `STOP_BC_CUSTOMER_DISCONNECTED`, for a Contact Center customer who disconnected, and 22, `STOP_BC_AGENT_DISCONNECTED`, for an agent who did. Counting those two values answers Farid's question.

Two more may turn up in the report. Value 25, `STOP_BC_MANUAL_API_TRIGGERED`, means the ZCC Voice API triggered the stop. Value 26, `STOP_BC_STREAMING_NOT_SUPPORTED`, means the queue does not support streaming.